Floot does not require users to buy AI credits from it, according to its Claude marketplace listing. The listing explains that Claude does the building with the user's existing Claude subscription. Floot is a plugin for building and hosting websites and mobile apps, and Claude is what writes the code in each Floot project.